A support engineer wrote a plugin that replaces a blunt refusal reason with friendlier text, yet the original reason keeps appearing. Claude Code's sec-default mod treats the same decision under another reason as a possible rewrite on `tool.check`, and runs the dispatch once more with the user tier left out:

```
next.to(e, "append")
```

The two runs differ only by the user tier, where a person's plugins sit. Where they differ and the chain's answer is not the stricter, the user tier rewrote it. The second run's deny or ask is then returned whole, with the engine's reason; the plain prompt, an ask that names nothing and that no host answers, is the exception. A stricter answer from the plugin, such as a deny over an ask, stands. The refusal enters the conversation as a tool result, a row that the engineer's plugin may still reword at `session.append`.